"Do I need a new way of pointing at my agent just because it runs on a timer?" The question comes from a developer at a pet-boarding service whose agent drafts feeding rosters and is started on demand today.

No new format is involved. When a scheduled deployment (a Claude Managed Agents object that creates a session on each cron firing) is created, `agent` and `environment_id` are both required, and they take the same shapes as in `sessions.create`. In the Python SDK:

```python
deployment = client.beta.deployments.create(
    name="Morning feeding roster",
    agent=agent.id,
    environment_id=environment.id,
    async_tools={"type": "enabled"},
    initial_events=[
        {
            "type": "user.message",
            "content": [{"type": "text", "text": "Check today's boarders."}],
        },
    ],
    schedule={
        "type": "cron",
        "expression": "0 6 * * *",
        "timezone": "America/Los_Angeles",
    },
)
```

The values the service already passes for on-demand sessions carry over unchanged. This is a beta feature, and the SDK adds the required `managed-agents-2026-04-01` header to the call.